If an analysis depends on a package that Claude would have to download while running, that download isn't possible in the Claude API's built-in sandbox. Only pre-installed libraries are available there, because the environment is cut off from the internet. This restriction belongs to the secure, sandboxed container of the code execution tool, which is where every one of the tool's operations runs.